**Pre-release checklist for a TypeScript service that uses the Managed Agents tool runner**

Before shipping, confirm each item for a service that pairs the session tool runner (the helper at `client.beta.sessions.events.toolRunner` that executes allowed custom tool calls in Claude Managed Agents) with its own event loop, called `followSession` here.

- [ ] **The SDK is current.** `@anthropic-ai/sdk` is on its latest version, since an older runner can run a tool call that was denied.
- [ ] **Both tasks run together.** The function that iterates the runner and `followSession` are awaited in one `Promise.all`.

```typescript
async function runTools() {
  for await (const call of runner) if (call.isError) console.error(`${call.name} failed`);
}
const stop = new AbortController();
try {
  await Promise.all([runTools(), followSession(stop.signal).finally(() => runner.abort())]);
} finally {
  stop.abort();
}
```

- [ ] **The signal is used.** `followSession` hands `stop.signal` to its requests, and `stop.abort()` sits in `finally`.
- [ ] **The loop outlasts a dropped stream.** The runner is aborted when `followSession` returns, so that function reconnects until the turn is over instead of returning when a stream closes.
- [ ] **The end of the turn is detected from status events.** `session.status_terminated` ends the loop. So does `session.status_idle`, unless `event.stop_reason.type` is `requires_action`, which signals that the session is waiting on the client and that streaming continues.
- [ ] **Paused custom calls are answered.** The branch for `evaluated_permission === "ask"` covers `agent.custom_tool_use` as well as `agent.tool_use` and `agent.mcp_tool_use`, because the runner sends no confirmations.